**Hi! Events are streaming in from my Claude Managed Agents session in Go, but where is the actual text the agent wrote? I just want it on stdout.**

It lives in the agent message events. Call `AsAny()` on each event from the stream, switch on its type, and handle `anthropic.BetaManagedAgentsAgentMessageEvent`. That event has a `Content` field holding blocks, so loop over them and print each `block.Text`:

```go
for stream.Next() {
    event := stream.Current()
    switch event := event.AsAny().(type) {
    case anthropic.BetaManagedAgentsAgentMessageEvent:
        for _, block := range event.Content {
            fmt.Print(block.Text)
        }
    }
}
```

`stream` is the value returned by `client.Beta.Sessions.Events.StreamEvents`. A complete loop also handles idle events to know when to stop and checks `stream.Err()` afterwards. If you are tailing after a reconnect, skip event IDs you have already seen before reaching the switch.